While checking this month's Claude bill, a purchasing assistant at a furniture maker spots a line that lowers what the company pays. She can't decide whether to book it as a promotion or question it as an unexplained item.

The line reads "Applied balance," and on an invoice for a Claude Team plan purchased directly on the web it is neither a new charge nor a discount on that invoice. It shows that a credit already sitting on the organization's account was used to pay part or all of the invoice.

Such credits have two origins: a credit note, which Anthropic issues when it refunds part of an earlier invoice, or an overpayment on an earlier invoice. Anthropic applies them to the next invoices automatically, so nobody at the company had to request it. To trace the amount, the assistant looks for a past credit note or overpayment.